Regressions that ship are the consequence Anthropic's Engineering plugin associates with weaknesses in testing. Three such weaknesses are named: integration tests that are missing, tests that are flaky, and coverage that is low. The plugin's `tech-debt` skill, which sorts technical debt into six types before ranking it, files all three under test debt. The skill file is `engineering/skills/tech-debt/SKILL.md` in anthropics/knowledge-work-plugins.